`/ship` and `/steward`, Claude Code's commands for opening and watching pull requests, start only from a line that you type at the Claude Code prompt. Otherwise they print `Nothing started. /ship starts only from a line that you type`, the `/steward` equivalent, or a message beginning `Nothing started. This line`. The session must also be one that you started yourself. If you see `This session was started by another session`, run the command in a session of your own.